By default, $10 at list prices is the most that one fix session can spend in the Sentry autofix quickstart for Claude Managed Agents; on reaching this hard cap, the session pauses. A flood of new Sentry issues could multiply that amount across many sessions, so no more than 3 fixes run concurrently by default, and the burst is logged and skipped. The spend cap is configured with `AUTOFIX_MAX_USD` and the concurrency limit with `AUTOFIX_MAX_ACTIVE`.